# How Claude Opus 4.8 behaves in long agentic runs

An agent harness is the code and prompt text that surround a model while it works through a long task with tools. Three behaviors of Claude Opus 4.8 affect how much of that harness you still need.

The first is progress reporting. Across long agentic traces, Claude Opus 4.8 gives the user more regular updates, and the updates are of higher quality. A harness may contain scaffolding that forces interim status messages, such as "After every 3 tool calls, summarize progress". With Claude Opus 4.8, try taking that line out. The model's own updates may still be too long, too short, or focused on the wrong content for your use case. In that event, describe explicitly in the prompt what an update should look like and supply examples.

Delegation is the second behavior. A subagent is a separate agent that the main model starts to handle part of the work, and Claude Opus 4.8 tends to spawn fewer of them by default. Prompting can steer this, so tell the model when subagents are desirable. A toy instruction for a coding use case reads:

```text
Do not spawn a subagent for work you can complete directly in a single response (e.g. refactoring a function you can already see).

Spawn multiple subagents in the same turn when fanning out across items or reading multiple files.
```

The third behavior is literal reading. Claude Opus 4.8 takes prompts literally and explicitly, particularly at lower effort levels, where effort is the parameter that trades capability for speed and cost. An instruction about one item is not silently extended to another, and requests you never made are not inferred.